`claude_chat_settings_updated` is a Compliance API activity type, returned by `GET /v1/compliance/activities`. It records that a user updated the settings for a conversation with Claude. The `claude_chat_id` string holds the tagged ID of the conversation whose settings were changed, with a value such as "claude_chat_01HX...".